**Quick comparison, please: who gets internet and who doesn't?**

*I maintain one Agent Skill that people use in three different Claude products, and I keep mixing up the network rules.*

Each product surface has its own rule for Skills:

- **Claude API:** no network access. Skills can't make external API calls or reach the internet.
- **Claude Code:** full network access, the same as any other program on the user's computer.
- **claude.ai:** full, partial or none, depending on user or admin settings.

The Claude API and Claude Code each have a fixed rule, at opposite ends, while claude.ai varies with settings. A Skill that has to work in all three can't depend on the network, since the Claude API never offers it.